**Q: How do I ship anthropic Python SDK spans to an OTLP backend? Do I hardcode the URL?**

You can leave the URL out of the code. Add a `BatchSpanProcessor` that wraps an `OTLPSpanExporter`, and the exporter reads `OTEL_EXPORTER_OTLP_ENDPOINT` and `OTEL_EXPORTER_OTLP_HEADERS` from the environment. OTLP is the OpenTelemetry Protocol, and the exporter comes from the `opentelemetry-exporter-otlp-proto-http` package, installed alongside `opentelemetry-sdk`.

```python
import os
from opentelemetry import trace
from opentelemetry.exporter.otlp.proto.http.trace_exporter import OTLPSpanExporter
from opentelemetry.sdk.trace import TracerProvider
from opentelemetry.sdk.trace.export import BatchSpanProcessor

provider = TracerProvider()
if os.environ.get("OTEL_EXPORTER_OTLP_ENDPOINT"):
    provider.add_span_processor(BatchSpanProcessor(OTLPSpanExporter()))
trace.set_tracer_provider(provider)
```

Register the provider before the first Claude call you want traced. This exports only the SDK's spans. The Claude API's server-side spans never pass through your process and need a destination registered in the Console. Both halves are in beta.